**Q: Code review flagged `claude-sonnet-5-6` as incomplete because our old value, `claude-sonnet-4-20250514`, ended in a date. Is the reviewer right?**

No, the string is complete as written. The Claude Sonnet 4 ID has a date suffix, but the Claude Sonnet 5.6 ID does not have one. `claude-sonnet-5-6` is a fixed ID, and no separate alias exists alongside it, so there is no longer or dated form to substitute.

On the Claude API, the change is just this:

```text
Before: claude-sonnet-4-20250514
After:  claude-sonnet-5-6
```

Amazon Bedrock's `bedrock-runtime` endpoint adds a prefix, `global.anthropic.claude-sonnet-5-6`, and that form has no date either.